**The shared task list in Claude Code agent teams**

The shared task list coordinates work among agents that have the Task tools. The lead, which is the main session, creates tasks, and teammates work through them. Every task is in one of three states: pending, in progress, or completed. Tasks reach teammates in two ways. You can tell the lead which task to give to which teammate, or a teammate can self-claim the next unassigned, unblocked task after finishing one. Agents without the Task tools don't use the list and coordinate through messages. Agent teams are experimental and require `CLAUDE_CODE_EXPERIMENTAL_AGENT_TEAMS=1`.